**How to sign in to MCP servers from Claude Code on a remote machine**

MCP (Model Context Protocol) servers connect Claude Code to outside tools, and some of them require authentication. Several releases in June 2026 changed how that sign-in works when no local browser is available.

1. **Notice that a server needs you.** Claude Code 2.1.193 (June 25, 2026) added a startup notice that appears when MCP servers need authentication. It points at the interactive `/mcp` menu.

2. **Authenticate from the shell instead of the menu.** Version 2.1.186 (June 22, 2026) added two CLI commands that work without opening `/mcp`. Replace `<name>` with the configured server name:

```bash
claude mcp login <name>
claude mcp logout <name>
```

3. **Finish the login over SSH.** The same release included `--no-browser` stdin redirect support so that the login can be completed in an SSH session:

```bash
claude mcp login <name> --no-browser
```

4. **Expect the paste prompt on headless hosts.** As of 2.1.191 (June 24, 2026), MCP OAuth in headless environments skipped the browser popup and went straight to the paste-the-URL prompt. That release also made OAuth discovery and token requests retry once after a transient network error, and made capability discovery (`tools/list`, `prompts/list`, `resources/list`) retry such errors with short backoff.

5. **Let a helper renew header auth.** For servers authenticated with a `headersHelper`, 2.1.193 made the helper re-run and reconnect automatically when a tool call returns 401 or 403.

Credentials for Claude Platform on AWS are refreshed elsewhere. Version 2.1.186 added a "Claude Platform on AWS - refresh credentials" option to `/login`, which is shown when `awsAuthRefresh` is configured.